Before a warehouse moves to a new shift pattern, the site manager is asked for a list of what could go wrong and what the team will do about it. His usual method is a whiteboard session followed by a photo that nobody opens again.

The skill for this in Claude Cowork is /risk-assessment, part of the Operations plugin. Its job is to identify, assess and mitigate operational risks, which are the three things he has been asked for: finding the risks, judging them, and deciding how to reduce them. He adds the Operations plugin and runs /risk-assessment in Cowork. The same plugin also includes /vendor-review, but that skill evaluates a particular vendor on cost, risk and a recommendation, so /risk-assessment is the one suited to a change inside his own operation.